One extra request from the back end is the price of a Claude login whose authorization values stay away from the browser. Ordinarily those values, including `redirect_uri`, `nonce` and `code_challenge`, are written into the URL that the browser is redirected to in Step 1. If you want them kept out, Sign in with Claude, a Claude Platform feature still in beta, has you send a pushed authorization request.